**We have quite a few agent definitions on our self-hosted Claude Managed Agents server, and I'm dreading a move from the Claude API to a cloud provider. Do I have to rewrite every model name into the cloud's format?**

You can leave them alone. Agents always name models by their Claude API IDs, such as `claude-opus-5-6`, and the self-hosted server translates the ID for the provider that you configured. An agent definition therefore works unchanged under any provider that serves its model.

Two conditions apply. The new provider has to serve the model that the agent names. And if a model is newer than your server's release, you might need to add it to the server's settings before agents can use it.